For a report generator at an engineering firm, Aisha wrapped an early build of the Anthropic C# SDK in her own plumbing: a loop that resent failed calls, a flag to abandon requests when a user closed the window, and raw HTTP code to fetch files. Version 10.0.1 (2025-11-18) added built-in counterparts. It added retries support and cancellation token support, the standard .NET way to stop an operation in progress. It added per-resource headers, a file download method, and the `HttpResponse.ReadAsStream` method for reading a response as a stream. On 10.0.1 or later, Aisha can lean on those features rather than her wrappers. The upgrade needs care, since 10.0.1 also made breaking changes, including the move from `DateTime` to `DateTimeOffset` and flattened service namespaces.